# Worked example: a long Claude Code session hits the gateway's token limit

Priya uses Claude Code through her company's LLM gateway, a proxy in front of the model provider. Deep into a refactoring session, a prompt returns a `400` in the form `prompt token count of N exceeds the limit of M`.

**Diagnosis.** She first rules out a version problem. In a gradual rollout on v2.1.265 through v2.1.267, the Artifact tool's schema carried a regular expression with `\p{...}` Unicode character classes. The Anthropic API accepts it, but gateways or upstreams that check each tool schema's `pattern` with their own regex engine rejected every request. That case calls for v2.1.268 or later, or for turning artifacts off, which drops the tool and its schema. Priya's error concerns tokens, so the cause is different: her gateway enforces a smaller context than the model's native window and rewrites the upstream error. Claude Code doesn't compact and retry on its own when it fails to recognize the rewritten text as a too-long error.

**Recovery.** She runs `/rewind`, selects the prompt that first returned the error, and restores the conversation. Then she clears the input and runs `/compact`. Had compaction failed as well, she would have rewound further.

**Prevention.** Suppose the gateway's limit is 128,000 tokens and its model's output limit is 16,000:

```bash
export CLAUDE_CODE_AUTO_COMPACT_WINDOW=128000
export CLAUDE_CODE_MAX_OUTPUT_TOKENS=15000
```

The first value equals the gateway's limit, and its minimum is 100,000 tokens. The second sits below the output limit.